**Getting non-engineers to use AI is hard at my company. What got HubSpot's marketers and customer success staff to pick up Claude?**

For those two groups, Claude projects were the catalyst for adoption, according to the HubSpot case study. Kipp Bodnar, HubSpot's Chief Marketing Officer, described how it spread: "Once somebody's done the hard work of finding the right context and creating a project with strong instructions, it just starts getting used and adopted." He also said, "Those projects covered the tangential use cases that other teams needed." In his account, the effort lay in one person's setup of context and instructions, after which the project got used.